**The life of a Datadog monitor, stage by stage**

The datadog-api skill in Anthropic's claude-tag-plugins repository documents a Datadog REST API call for each stage of a monitor's life.

**Drafting.** A monitor definition starts with a `type`, chosen from `metric alert`, `query alert`, `service check`, `log alert`, `trace-analytics alert`, `slo alert`, `event-v2 alert`, `composite`, `process alert`, `rum alert`, `ci-pipelines alert`, `audit alert` and `database-monitoring alert`.

```
{"type":"metric alert","query":"avg(last_5m):...> 0.8","name":"...","message":"@slack-oncall","options":{"thresholds":{"critical":0.8,"warning":0.6},"notify_no_data":false,"renotify_interval":0}}
```

**Checking.** Sending that body to `POST /api/v1/monitor/validate` validates it and creates nothing.

**Creating.** The identical body sent to `POST /api/v1/monitor` creates the monitor.

**Running.** The monitor's `overall_state` takes one of seven values: `OK`, `Alert`, `Warn`, `No Data`, `Skipped`, `Unknown` or `Ignored`.

**Editing.** `PUT /api/v1/monitor/{id}` applies an update from a partial body that carries only the fields being changed.

**Silencing.** A downtime suppresses monitor notifications. The skill's reference prefers muting through a v2 downtime with `monitor_identifier.monitor_id`, and unmuting by cancelling that downtime. The older `POST /api/v1/monitor/{id}/mute` and `POST /api/v1/monitor/{id}/unmute` calls still respond, but they are legacy and have been removed from the API reference.

**Removing.** `DELETE /api/v1/monitor/{id}` deletes the monitor. If SLOs or composite monitors might reference it, the reference says to check `/api/v1/monitor/can_delete?monitor_ids=1,2` beforehand.